Growers using a greenhouse management assistant send two kinds of messages. "Shift the tomato watering to dawn" is an order. "I wonder whether the east fans run too long" is musing. The developer wants action on the first and only an opinion on the second.

The recommended autonomy block for Claude Fable 5.1, added to the system prompt, draws that line. Reversible actions that follow from the request go ahead unasked, and the model stops only for destructive actions or real scope changes that the user must decide. An exception covers the musing:

```text
For reversible actions that follow from the original request, proceed without asking. Stop only for destructive actions or genuine scope changes the user must decide.
```

```text
Exception: when the user is describing a problem, asking a question, or thinking out loud rather than requesting a change, the deliverable is your assessment. Report your findings and stop. Don't apply a fix until they ask for one.
```

The watering schedule changes right away. The fans get an assessment and stay as they are until the grower asks.